A product manager at a language school forwards a one-line request to her developer, Wen: teachers want to be in two Zoom classes at once. Wen needs to know what to ask before estimating the work.

The reference on multiple meetings in the meeting-sdk skill of the Zoom plugin, a partner-built Claude plugin in anthropics/knowledge-work-plugins, names three things to clarify. First is the platform: Web, Windows/macOS, Android/iOS, or Linux. Platform matters because the same reference suggests separate processes for desktop apps and separate browser profiles or containers for the web, if the environment supports them. Second is whether the person needs audio/video in both meetings concurrently, or only needs to monitor or view one meeting while connected to another. Third is whether any compliance constraints apply, such as recording or transcription. Wen can send those three questions back to the product manager.